To save effort, a developer at an advertising agency once wrote a single permission rule that lets all staff perform any `list` action. It lives in the agency's own authorization service, a policy engine that controls access to self-hosted Claude Managed Agents in place of the built-in roles. He assumes a broad rule like that will survive the 0.20.0 upgrade untouched.

Rules that match actions by a pattern need review before the servers are upgraded. Release 0.20.0 renames certain actions and splits others into narrower ones, and rules written for the old names can silently grant more than intended. His rule is a direct example: in 0.20.0, allowing every `list` action lets people read each other's memories.

While the old release is still running, he goes through each pattern-based rule in the service and checks what it allows under the new action names.